To cut Claude off when a spoken answer goes astray, simply begin speaking, and it stops to hear you. Your ordinary pace is fine, since Claude is designed to follow natural speech patterns, and a complex question often goes better when its parts come one by one. Surroundings matter as well. Continuous listening (hands-free mode) does best with a single detectable voice, so a quiet space suits it, while a crowded or loud spot calls for holding a button as you talk (push-to-talk). These tips apply to voice mode in the Claude apps.